A designer adapting the Claude for Manufacturing plugin for her company wants to give the maintenance pages an orange scheme and the quality pages a green one. She would also like a large factory picture and a slogan across the top.

The plugin's house style, `shared/artifact-style.md`, rules out all of it. Its "What not to do" list tells the plugin's skills: "Do not invent a new palette per skill." It also says: "Do not add a hero, an illustration, or marketing copy."

The reasoning is that one visual system makes every page a skill produces read as the same product. The pages are operating tools for a plant, and the style describes the target as "A shop drawing, not a landing page." To stay within it, she uses the shared color tokens and opens with the plant name, the page's job and a timestamp.